**Adding and changing a session's resources in the Claude API beta**

Adding a resource to a session in the Claude API beta takes a `POST` to `/v1/sessions/{session_id}/resources`, and a `GET` on that path lists what the session has. Work on one particular resource needs both IDs in the URL: `/v1/sessions/{session_id}/resources/{resource_id}`. There, `GET` fetches the resource, `POST` updates it and `DELETE` deletes it. The five operations are named Add Session Resource, List Session Resources, Get Session Resource, Update Session Resource and Delete Session Resource.